**Can our internal account number go in `anthropic-user-profile-id`?** *Our mobile app already includes it in every call, so forwarding it to the Claude API would be easy.*

That plan has two problems. First, the header takes the `uprof_` ID that the Claude API returned when you created the customer's user profile, not your own identifier for them. Send that ID on every request you make for the end customer.

Second, the value must not come from the client. If you trust what the app sends, one end customer could submit requests under another customer's user profile. Look the ID up in your own record of the signed-in customer instead, and set it in a single shared place, such as your gateway or API client wrapper.